Halfway through a language lesson, Sofia's Ruby tutoring app has to give Claude new operator instructions, such as switching to exam practice. So far she has slipped them into the learner's next message. She would also like more detail on the output tokens that each reply consumed.

Version 1.44.0 of the Anthropic Ruby SDK, released on 2026-05-28, added support for both: mid-conversation system blocks, which place system content partway through a conversation, and the `usage.output_tokens_details` field. That release also added `claude-opus-4-8`.

A related addition came in version 1.50.0 (2026-06-24), when the client gained support for `system.message` streaming events. Sofia needs 1.44.0 or later for the system blocks and the usage field, and 1.50.0 or later if her code has to handle `system.message` events while streaming.